A technical editor receives a draft that a colleague shared with him and needs it as a Markdown file for his own tools, while the print team wants a PDF and the legal reviewer works in Word. The draft lives in Claude Docs, where exporting takes two steps: click Export, then pick a format. Six choices are offered:

- Word
- PDF
- Markdown
- HTML
- plain text
- Google Docs

He picks Markdown for himself. Because people with any access level have been able to export most shared docs since December 2, 2026, the print team and the reviewer can follow the same two steps on their own, choosing PDF and Word respectively, provided the doc has been shared with them.